Resubmitting an unchanged file won't clear a block that seems wrong in a Claude Enterprise organization, since an identical skill gets an identical verdict. The way forward is to change the skill so that it deals with the flagged issue, then upload the edited version. That is the remedy for a suspected mistaken block from skill and plugin scanning, Claude's check for malicious skills and plugins.